Lena, a freelance web developer, moved to Alacritty on her new laptop and wanted Claude Code to handle the terminal's setup for her. She also finds colored code hard to read in bright daylight and would like to switch the coloring off now and then.

Claude Code 2.0.74, released December 19, 2025, covered both wishes. It added `/terminal-setup` support for four terminals: Kitty, Alacritty, Zed and Warp. Lena runs the command inside Claude Code:

```
/terminal-setup
```

The coloring of code is called syntax highlighting. The same release added a ctrl+t shortcut in `/theme` that toggles it on or off. She types `/theme`, presses ctrl+t to turn highlighting off, and presses ctrl+t there again when she wants it back.